**If the server blocks something dangerous under `auto`, does my Managed Agents session die? I'm planning long jobs and want to know whether to build restart logic.**

The session keeps running. In Claude Managed Agents, the `auto` permission policy has the server evaluate each tool call, and a call evaluated as high-risk is denied. The tool does not run. The agent receives an error tool result with `is_error: true` and this text, with the tool's name filled in:

```
Permission to use {tool_name} has been denied.
```

A denial like this needs no restart on your side, and it also offers no appeal: your client cannot override it. Sending a `user.tool_confirmation` event for the denied call is rejected with a 400.